On a shipyard's scheduling server, installing packages is a hassle, so a developer pulls Claude Enterprise cost data with cURL from a cron job. Several claude.ai projects never reach the output file.

The job stops after the first page. A Usage and Cost Analytics API cost report, including the beta breakdown by project and project tag, can span several pages, and cURL retrieves one per call. The paging has to be scripted:

1. Send the request and save the rows in `data`.
2. Check `has_more` in the response. If it is `false`, stop.
3. Otherwise, repeat the same request with `page` set to the response's `next_page` value, and go back to step 2.

If the developer can install the `ant` CLI or an SDK after all, this logic goes away, since both request every page automatically.